**Q: I'd like to preload a batch of events when I create a Claude Managed Agents session. How many can I send, and if one is malformed, do the good ones still go through?**

The `initial_events` array on `sessions.create` takes up to 50 events of two types, `user.message` and `user.define_outcome`, and processes them in order. There is no partial success. Validation is all-or-nothing, so a single failing event means that no session is created at all. One tighter limit applies within the 50: only one `user.define_outcome` event is allowed per create, and it must include a rubric. These calls use the `managed-agents-2026-04-01` beta header, and Python users need `anthropic>=0.118.0`.